`POST /v1/organizations/plugins`, which creates a plugin in the Claude Enterprise Plugins API, uses distinct status codes for bad uploads and bad destinations. It returns `400` when the upload breaks the upload requirements and `413` when the request body exceeds 200 MB. It returns `403` when `marketplace_id` is a member's personal marketplace. It returns `404` when `marketplace_id` is not a marketplace of your organization, in which case take the ID from the list marketplaces endpoint, `GET /v1/organizations/plugin_marketplaces`.